Suppose a pilot group used Claude Desktop on 3P (Claude Desktop on a third-party provider) through MDM and is now switching to the Enterprise Admin Console. The sessions, projects, memory, and similar local data from the earlier configuration can carry over through a background process that runs a single time on each computer. Users who want their claude.ai history must still run the import wizard, since this process leaves that history out. The process is the automatic import of earlier third-party sessions.